Claude Fable 5.1 at its default effort was tested against output caps, meaning per-turn token limits, on two different task sets. On a stratified 100-problem SWE-bench Pro subset, one run per cap on August 26, 2026, solved 94 problems at both 16,384 and 64,000 tokens; these scores are not comparable to those of the 482-problem set it was drawn from. On Anthropic's separate internal repository-task set, an attempt cost $8 USD at 16,384 and $13 USD at 64,000, priced as a customer is billed with a 5-minute prompt cache.